**I'm not an admin. Any way to get this kind of pull request help on my own changes?**

Yes, through Anthropic's Claude Code. On a change you have made, run:

```
/ship
```

Claude reviews the change and works on feedback and failing checks to help get it ready to merge. The command does not override your repo's controls: what can merge depends on your permissions and the repository's branch rules. If your team later wants this work under one policy, an admin can turn on Claude Ship, Anthropic's product for automating GitHub pull requests.